**Q: A session failed on our Claude Code self-hosted runner. The debug log gets uploaded when the session ends, so I shouldn't need to log in to the machine, correct?**

That's out of date. Claude Code 2.1.319, released November 6, 2026, removed the self-hosted runner's end-of-session upload of a session's debug log.

A failed session's log stays on the runner host, so that is where to look for it. The exception is the `--remove-session-state` flag: the log stays on the host only when that flag isn't set. If your team depends on debug logs to diagnose failed sessions, check whether the runner is started with `--remove-session-state`, because no end-of-session upload provides a second copy on 2.1.319 or later.